**I run a host that gives every Claude Code session its own config directory. Can I pick a shorter name for the folder where transcripts go? And separately, is there a key action for deselecting text?**

Claude Code 2.1.234 added both. For the first, set the optional environment variable `CLAUDE_CODE_PROJECT_DIR_NAME`. It exists for hosts like yours that assign each session a separate config directory, and it lets them choose a short name for the per-project transcript directory.

For the second, that version introduced a keybinding action named `selection:clear`. Bind a key to it, and pressing that key clears a text selection made inside the app. The action works in the agents view as well.